Merging two accounts, a photo-printing service plans to delete one organization, and a developer asks how long its Anthropic access events will outlast it. The answer differs by where they are stored. On the Compliance API Activity Feed, Access Transparency events follow the feed's retention of 6 years. The Access Transparency transparency log (beta) has no expiry, and Anthropic does not delete its entries.

The log is kept if the organization stops using Access Transparency, and it is kept after the organization is deleted. Removing entries is the very change an append-only log exists to detect. Its entry bundles hold each event's leaf fields, the event fields serialized into the log, so those fields remain for as long as the log does. The developer should note two lifetimes rather than applying the 6-year figure to both.